Token use that can substantially exceed a typical Claude Code session is the reason Anthropic advises beginning with a scoped task and learning from it what usage looks like. There is also a confirmation step on first use, when Claude Code displays what it is about to run and requests the user's approval. Both the advice and the prompt apply to dynamic workflows.